Losing HIPAA readiness for an organization is the consequence of one answer given during setup for Enterprise Frontier Safeguards (EFS) on Claude Platform, and undoing it is difficult or impossible. The opposite situation also has a cost: EFS is withheld from any organization that processes protected health information (PHI). For that reason, a company with PHI in its customers' traffic works out a plan to split it off before it accepts the terms. The answer in question is the Verification Portal's confirmation that the organization processes no PHI.